Four situations in a paid generation pipeline are handled without a clickable option picker. One is the Gate 1 plan summary shown before generation begins. Another is a progress update sent mid-flight. A third is a yes/no question that carries no meaningful tradeoff, and the fourth is an open-ended approval that invites the user to type custom feedback. The QuickDesign skill, from the quickdesign plugin in anthropics/claude-plugins-community, sets these out in its confirmation rules as the cases where Claude should not call the `AskUserQuestion` tool.